Lukas spends his day in the terminal with Claude Code and dislikes switching to a browser whenever he wants to check what Anthropic's free courses say about a topic. He would like Claude Code to look it up for him.

The Claude Academy connector is a Model Context Protocol (MCP) server, and Claude Code registers it with one command:

```bash
claude mcp add --transport http claude-academy https://academy.claude.com/mcp
```

The command names the server `claude-academy`, selects the HTTP transport, and points at the Academy endpoint. No account or token is involved. To verify the result, Lukas runs this inside Claude Code:

```
/mcp
```

The server shows as connected. He can then ask something like "What does the Claude Code 101 course cover? Show me its lesson list."